An agent in the Claude Managed Agents beta can delegate: it can pass work to other agents acting as subagents, pass work along in dynamic workflows, and, if you choose, consult an advisor model. All of this is configured in the agent's `multiagent` field. Dynamic workflows start out enabled when the type is `multiagent_20261001`, so turning them off requires disabling them explicitly.